**Q: Backfilling descriptions for an old product catalog with Claude. Nobody watches it run. Worth running `/claude-api latency-optimize`?**

It's the wrong tool for that job. `/claude-api latency-optimize` exists to shorten the wait for a completed task, and its profiling begins by working out what people wait for. A backfill has no one waiting on the response. Look at Batch Processing and the `/claude-api cost-optimize` subcommand instead, since those suit Claude API traffic that nobody waits on. If you do start the latency workflow on such a workload, it tells you so and points you to those two options.